**Does an empty tag pair mean something was redacted, and which field flags it?**

A `text` block from the Compliance API remote session messages endpoint (Claude Enterprise) contains this:

```
<system-note></system-note>
```

**Answer:** No field flags it, and the empty pair proves nothing either way. `<system-note>` is one of the tags that hold text Anthropic adds for Claude in Claude Tag and the new projects experience. The transcript can leave out some or all of the text between tags that Anthropic added, while the tags themselves stay, which is one way an empty pair appears. A person can also type these tags, though, so you can't conclude that text was removed. The reverse holds as well: a pair with text inside may be only partly complete.